To be certain about limits during a trial forecast in Claude Science, a user has two steps to take: switch off research connectors in Settings > Connectors, and keep the optional BACKGROUND field of the request at none when its content is sensitive. These steps matter because two limits exist only as instructions that the agents receive, with no enforcement behind them. One is the "files only" setting; the other keeps the question and background out of web-searching steps. The guidance comes from the README of the clinical-trial-forecast skill in the anthropics/life-sciences repository.